Prompt caching and Claude fast mode interact through one rule: cached prefixes are not shared between requests at different speeds. A cached prefix is the opening portion of a prompt held in the prompt cache. When an application falls back from `speed: "fast"` to standard speed, for example after a rate limit error, the standard-speed request cannot use what the fast requests cached, and the result is a cache miss.